**`.claude/settings.json` in multi-repository sessions**

`.claude/settings.json` takes effect as project settings for at most one repository in a Claude Code self-hosted session that has several repositories. Outside a project thread, Claude Code reads project settings from the directory the session starts in. For any other repository's file, a hook defined in it doesn't run, a deny rule in it doesn't apply, and its `env` isn't set. In a project thread, no repository's file acts as project settings. Self-hosted environments are in public beta on Team and Enterprise plans.